A product manager at an insurance company is planning a system in which an AI model will carry out tasks as an agent. He wants testing to shape the design from the beginning, and he is looking for a talk by someone whose company works that way.

One that fits is the Code w/ Claude 2026 session "How NRI picks models with business-task benchmarks: A continuous eval loop for enterprise adoption". The speaker is Yuki Kitamura, General Manager, who shares NRI's evaluation-first approach. The session description says that the talk includes frameworks for evaluation-driven design in the agentic era, which is the part closest to the product manager's problem. The description also gives the background to the approach: NRI runs continuous, business-perspective model evaluations across industries and business types, beyond standard LLM benchmarks, to give clients the right model for each release.